Whether a Claude Managed Agents session survives an error depends on whether the error can be retried. If it can, the session is scheduled again and waits for the orchestration system to pick it up; during that time its status reads `rescheduling`. If the error is unrecoverable, the session ends permanently and cannot be used again, with status `terminated`, the same value that a completed session gets. The errors themselves are reported separately, as `session.error` events in the session's event stream.